**Postmortem: a support channel lost its Claude instructions**

*System:* Claude Tag, managed through Anthropic's Terraform provider (the Claude Tag API is a beta for Claude Enterprise organizations).

**What happened.** An engineer added a resource for a Slack channel that had been set up in Claude Tag months earlier and had stored instructions:

```hcl
resource "anthropic_beta_claude_tag_slack_channel" "support" {
  slack = {
    workspace_id = "T01ABCD2EFG"
    channel_id   = "C0123456789"
  }

  settings = {
    enabled = true
  }
}
```

After `terraform apply`, the instructions were gone and could not be restored.

**Why.** A Claude Tag resource is a complete statement of one channel's or workspace's settings. Terraform clears whatever the resource omits, and an inherited value applies in its place, which for a channel can be the workspace's value. Only a channel's reply mode survives being omitted. On something already set up, the first apply therefore wipes each stored setting absent from `settings`, permanently. Had `enabled` been the omitted setting, the apply could have turned Claude on or off.

**The missed step.** Nobody looked the channel up with the Claude Tag API. An empty result would have meant that a new resource was safe to add. This channel would have been returned, which signals existing setup and leaves two options: write out every setting worth keeping, or import.

**What we do now.** Existing channels come in through an `import` block, written instead of a resource block. It takes the channel's `slch_` ID, which is Claude Tag's identifier and differs from Slack's:

```hcl
import {
  to = anthropic_beta_claude_tag_slack_channel.support
  id = "slch_011CZkZmRt4vNq8sHbYw2KdX"
}
```

Workspaces carry the same first-apply risk. We import them with an `anthropic_beta_claude_tag_slack_workspace` address and the `slws_` ID that List Slack Workspaces returns.